A green tile on a car-wash franchise's status board says "membership report: OK" whenever the nightly run is marked a success. One morning the tile is green and the report is missing.

The board is reading more into that status than it carries. On a self-hosted Claude Managed Agents server, a scheduled deployment starts a new session at each set time, and a run counts as a success as soon as that session starts. A model call can fail afterward without changing the result. To confirm that the agent finished the report, read the session history.

The opposite problem, where the deployment stops starting sessions at all, calls for a different check. Use the server API key to list the runs that have errors, and work from each error to fix the scheduled deployment.